**Lab exercise: run a paused deployment by hand**

*Goal:* see how pausing and manual runs interact in Claude Managed Agents scheduled deployments (beta). A deployment creates agent sessions on a cron schedule. You need an existing one, with its ID in `$DEPLOYMENT_ID`.

Define a helper that sends the required headers:

```bash
api() {
  curl -fsSL -X "$1" "https://api.anthropic.com$2" \
    -H "x-api-key: $ANTHROPIC_API_KEY" \
    -H "anthropic-version: 2026-10-21" \
    -H "anthropic-beta: managed-agents-2026-04-01"
}

api POST "/v1/deployments/$DEPLOYMENT_ID/pause"
api POST "/v1/deployments/$DEPLOYMENT_ID/run"
api GET  "/v1/deployment_runs?deployment_id=$DEPLOYMENT_ID"
api POST "/v1/deployments/$DEPLOYMENT_ID/unpause"
```

**Call 1, pause.** Future scheduled triggers are now suppressed, while any session that was already running continues. The deployment's `paused_reason` becomes `{"type": "manual"}`. Had the platform paused it after an unrecoverable session-creation error, `paused_reason.error.type` would instead repeat the `error.type` of the failed run.

**Call 2, run.** Manual runs are permitted during a pause, so a session is created immediately. This endpoint (Python SDK: `client.beta.deployments.run(id)`) is the way to try out a deployment without waiting for cron.

**Call 3, list.** Find the new deployment run record and confirm that its `trigger_context.type` is `"manual"`.

**Call 4, unpause.** The schedule is active again and `paused_reason` is cleared.

*Question:* your webhook handler listens for `deployment_run.*` events and received none for call 2. Is it broken?

*Answer:* no. Those events report the started, succeeded and failed outcomes of scheduled runs only. A manual run emits none of them, which is why call 3 reads the run record directly.